Resending the entire history on every turn is the default for the Claude Messages API, which is stateless. A developer who would rather send just the new messages can have the API hold the conversation through message threads, currently in beta. This doesn't replace the application's own copy of the full conversation, because a thread lasts only a short time and is kept on a best-effort basis.